**The 200K-token cutoff for Claude Code's idle summarizing is adjustable, right?**

Right. The variable `CLAUDE_CODE_IDLE_COMPACT_MIN_TOKENS` moves the minimum conversation size for idle compaction, the Claude Code terminal feature that summarizes a long conversation after about 54 minutes idle, just ahead of the one-hour prompt cache expiry. Without a change, only conversations of 200K tokens or more get compacted this way. Check your version first, because the variable needs Claude Code 2.1.290 or later. To stop idle compaction entirely, there is a separate control with the same version requirement: `"idleCompaction": false` in settings.json.